**Q: My team works in Notion, and my partner prefers Canva. Can report-builder put the report there, and what happens if the connection is missing?**

It can do either. When the owner's stored output preference is docx, md, notion or canva, the report-builder skill in Anthropic's Small Business plugin delivers the same report content in that form. The docx and md preferences produce a DOCX or markdown file. For notion, a page is created via the connector at a named destination, never overwriting. For canva, the Canva connector creates a Canva Doc as a new design each run, named with the date, with tables turned into lists.

If Notion or Canva is not connected, the skill falls back to the visual HTML artifact and says that is why. The XLSX workbook still ships alongside.